Why would a minted key for Claude Platform on AWS stop working earlier than the duration it was requested for? Two other limits can cut it short. If the credential behind the key expires in 45 minutes, the key ends at that point too, whatever was asked for. If the request exceeded 12 hours, the 12-hour ceiling applies. The shortest of the three limits always decides when a short-term API key, the SigV4 alternative passed as `api_key`, expires.